**Q: I'm new to SOX testing. How many instances should I test for a control that runs once a month, or once a week?**

It depends on how often the control runs and on its risk level. The audit-support skill in Anthropic's finance plugin gives this sample size guidance for the less frequent controls:

| Control frequency | Expected population | Low risk | Moderate risk | High risk |
|---|---|---|---|---|
| Annual | 1 | 1 | 1 | 1 |
| Quarterly | 4 | 2 | 2 | 3 |
| Monthly | 12 | 2 | 3 | 4 |
| Weekly | 52 | 5 | 8 | 15 |

A monthly control therefore needs 2, 3 or 4 samples, and a weekly control needs 5, 8 or 15. An annual control is tested once at any risk level. The skill does not give audit advice, and qualified financial professionals should review the workpapers.